A team that accesses Claude through a cloud platform and wants to attribute traffic to individual end customers has two questions to settle before creating anything. Which organization will hold the customer records, and how will their IDs be sent with requests? Both answers are set by the cloud platform in use. The records in question are user profiles, and the check belongs ahead of creating the very first one.